**`stop_details.resumption.type` decides whether to continue**

`stop_details.resumption.type` is the value to read after every response in Resumable Messages, the Claude API beta for turns that span several requests. As long as it equals `available`, run another round:

1. Add the response's `content` to the turn's `assistant` message.
2. Put that response's token in `resumption.token`.
3. Send the request again.

Stop once `stop_details` offers no `available` token. At stops such as `end_turn` or `tool_use`, the `resumption` field is absent altogether.